**`cause` and `answer` in server logs for grant tests**

`cause` and `answer` are the log fields that settle tests 3 and 4 of a workload authorization grant (beta) in self-hosted Claude Managed Agents. Search your servers' logs for each test's session ID; `cause` must be `grant_refused` both times. Test 3 uses an agent unknown to the authorization server, with the same entry and vault, and expects `answer` `invalid_grant`. Test 4 uses the allowed agent with a test vault whose credential adds only an existing scope it can't have, and expects `invalid_scope`. Otherwise test 4 passes only on the administrator's confirmation that the token was issued without that scope.